The payroll-prep skill in Anthropic's small-business plugin renders its run sheet by default as an HTML page in the house style. Three figures appear as stat tiles: headcount, total gross, and cash leaving the account. Each person gets a row with hours and pay set in tabular-nums. Every anomaly flag carries a pill and is attached to the person it belongs to. When Gusto reports blockers that stand in the way of the payroll, they get their own plain-English panel.